**Moving shell commands into a subfolder of /tmp**

Diego administers a build server where several jobs keep scratch files in `/tmp`. A Claude agent runs shell commands there too, and he wants its `/tmp` paths pointed at `/tmp/sandbox` without refusing each request.

The approval callback in the Claude Agent SDK can do this after the user approves. For a `Bash` call, it copies the input, rewrites the `command` field, and returns the copy in the allow result, so the tool runs with the modified input.

Inside Python's `can_use_tool(tool_name, input_data, context)`:

```python
if tool_name == "Bash":
    sandboxed_input = {**input_data}
    sandboxed_input["command"] = input_data["command"].replace(
        "/tmp", "/tmp/sandbox"
    )
    return PermissionResultAllow(updated_input=sandboxed_input)
```

Inside TypeScript's `canUseTool`, which receives `toolName` and `input`:

```typescript
if (toolName === "Bash") {
  const sandboxedInput = {
    ...input,
    command: (input.command as string).replace(/\/tmp/g, "/tmp/sandbox")
  };
  return { behavior: "allow", updatedInput: sandboxedInput };
}
```

An earlier permission step can allow or deny a call before the callback runs, so only calls that reach it get rewritten.